Bug fixes for a crossword-publishing app all go through Claude Opus 5.5, and the sole developer hopes that handing pieces of each job to a cheaper model will cut the bill for free. Claude Managed Agents supports this through its multiagent orchestration, where an orchestrator model delegates work to subagents. The saving came at a price in quality when Anthropic measured it on 134 repository coding tasks in October 2026.

Claude Opus 5.5 alone at `medium` effort passed 72.1% of attempts at $4.78 USD each. As an orchestrator at `medium` with Claude Haiku 5.5 subagents at `medium`, it passed 68.8% at $3.35 USD with no added prompt. With a 113-word delegation prompt set as the orchestrator's system prompt, it passed 67.9% at $3.27 USD. The developer should plan for cheaper attempts and a few points fewer passes.